**The availability tag of the Zoom Scheduler API**

The availability tag groups five Zoom Scheduler API operations, as listed in the Scheduler reference of the Zoom plugin for Claude. Two act on the collection path and three act on a single item identified by `availabilityId`. Each line shows the method, the path and the operation ID:

```
GET    /scheduler/availability                   list_availability
POST   /scheduler/availability                   insert_availability
GET    /scheduler/availability/{availabilityId}  get_availability
PATCH  /scheduler/availability/{availabilityId}  patch_availability
DELETE /scheduler/availability/{availabilityId}  delete_availability
```